**My habit is strict schemas: unknown value, throw. Should I validate a Managed Agents session's `async_tools` object that way, allowing only `"enabled"`?**

Loosen it for this object. Code that reads `async_tools` on a Claude Managed Agents (beta) session should tolerate a `type` value it doesn't recognize, and also a field it doesn't recognize. The names differ by SDK: the object is `asyncTools` in Java and PHP and `AsyncTools` in C# and Go, where the inner field is `Type`.

In Python, compare the value without raising on anything else:

```python
if session.async_tools.type == "enabled":
    print("answer each call when its event arrives")
else:
    print("other async_tools type:", session.async_tools.type)
```

If you deserialize the response yourself, let extra keys in that object pass without an error.